**Q: Same chore, every week. Can Claude Cowork just repeat it without me kicking it off?**

It can. Claude Cowork lets you set up recurring tasks, meaning tasks that run automatically on the schedule you prefer. You decide the timing, and the task then runs on that schedule while you focus on other priorities. Because Cowork is built for delegating complete, multi-step work to Claude, the chore you schedule can involve several steps. Scheduling is one of two ways to work in Cowork. The other is working alongside Claude, which is the one to pick when you want to provide input on a task yourself.